**Restricted org. Can we still delete a stale credential from a Claude Tag Bundle? And read Bundles?**

Usually yes to both. The restrictions that stop some organizations from adding to a Bundle in the Claude Tag API (beta, Claude Enterprise organizations only) don't prevent deleting a credential or a domain entry, and the checks don't apply to reads.

The exception is an organization that uses a customer-managed encryption key (CMEK). It can get a `403` on the delete, and it can get a `403` with no `error_code` on any request, reads included, so don't assume that field is always present. Also remember that a restricted organization might be unable to add the credential back afterward.